**General HTTP errors on Approve Spend Limit Increase Request**

Approve Spend Limit Increase Request is the Claude API endpoint that moves a member's pending spend limit increase request to `approved`. It can fail in two ways. One is its own error code, `sandbox_egress_restricted`, returned with HTTP status 403 as the value of `error.details.error_code`. The other is the set of general HTTP errors of the Claude API, which any method can return, this one included.